A `cursor` in the MCP Events extension (SEP-3415, Final, created 2026-10-05) is an opaque string, managed by the server, that stands for a position in the event stream. A client that passes `cursor: null` asks to "start from now", and this holds in poll, push and webhook delivery alike. No historical events are replayed. The server answers with a fresh cursor for the current position, or with `null` when the event type has no replay support.